A release manager has drafted rules for which changes an AI agent may approve, but she has never seen them applied to real work. Making every merge depend on untested rules from day one seems rash to her.

Anthropic's advice for Claude Approvals agrees with her caution. Claude Approvals is the beta agent in Claude Ship that applies a team's approval policy, written as a file in the repository. For most customers, Anthropic recommends enabling it first in observe-only mode. The purpose is to build confidence in the policy before merges depend on it.

The order has two steps. First, the team runs the policy in observe mode until it trusts the policy. Afterward, the team configures the repository's branch protection to require Claude Approvals' green light.